Something looks off in the logs of a tool that rewrites legacy code modules through the Claude API. The next job is sent only two minutes after the previous answer finishes, yet the long shared style guide is billed as new every time.

The cause is where the Claude prompt caching clock begins. An entry's lifetime (its TTL) is measured from the start of the request that writes or reads it, so generation time uses it up. After a 4-minute generation, about 1 minute remains for the next request to start before a 5-minute entry expires. Four minutes of rewriting plus a two-minute wait puts the starts six minutes apart.

The developer should log request start times. For start-to-start gaps of 5-60 minutes, the 1-hour TTL fits:

```json
"cache_control": {"type": "ephemeral", "ttl": "1h"}
```

On Claude Fable 5.2, Claude Fable 5.1 and their Mythos counterparts, a `max_tokens: 0` keep-alive on the 5-minute TTL usually costs less.